Async tools in a Claude Managed Agents (beta) session change how custom tools are called: Claude invokes them from scripts, not directly. That affects `web_fetch`, which opens only URLs that came from an accepted source. A URL in a custom tool's result can count only after two steps. Claude first reads that the script has ended, and then writes the whole URL in a message or a later script. From then on the URL can count, unless the result is marked `is_error: true`. A tool that merely repeats input built by a script is treated the same way.